# Troubleshooting: mail still gets deleted after disabling deletion in Claude for Outlook

**Symptom.** You added `disabled_features=mail.delete` to the Claude for Outlook manifest, yet Claude deleted mail or messages disappeared.

**The user has a different installation.** The setting applies only to the add-in installed from your edited file. Remove any store deployment and turn off store installs. If the manifest had been deployed before, confirm that you raised its `<Version>` number before uploading it in the Microsoft 365 Admin Center.

**A bootstrap endpoint or Entra claims supply their own list.** When either returns `disabled_features`, that list takes the place of the manifest's. Include `mail.delete` in it.

**A feature is turned off in the Enterprise Admin Console.** Turning off any feature there makes the console's list replace the manifest's. The console does not let you set `mail.delete`, so Claude can then delete mail for members who sign in to your organization.

**The deletion came through the Microsoft 365 connector on another surface.** Claude on the web, Claude Desktop, and Claude for M365 add-ins deployed without the setting can still use it. In your Claude organization's connector settings, block these tools:

```
outlook_trash_thread
outlook_batch_delete_messages
outlook_delete_draft
```

**Another connector was used.** The manifest setting leaves the mail-deleting tools of other connectors working.

**A retention policy emptied a folder.** Filing is still allowed, so Claude may have moved mail into a folder that your retention policy cleared afterward.